The chart says a tile-and-flooring estimator got dramatically worse after one harmless sentence was added to its prompt. The numbers come with decimals and a neat table, and the product lead wants to revert and announce the finding. The estimator runs on the Claude API.

Anthropic's eval guidance says to check the measuring instrument first. Before trusting an eval to say which model, prompt or configuration is better, confirm that the eval itself is sound. A broken one produces confident-looking numbers that point in the wrong direction, and in practice the most surprising results usually turn out to be bugs in the eval rather than facts about the model.

The team therefore runs a handful of cases end-to-end, then inspects the cases, harness, metrics and grader in the actual code, config and data. The prompt comparison is meaningful only after that.